**Effort, adaptive thinking and fast mode in the Claude API C# SDK**

A C# request to the Claude API is built as a `MessageCreateParams` object. Three of its settings are easy to confuse because each lives in a different place: effort, thinking and speed.

Effort is one level down. It belongs to the `OutputConfig` object, and `MessageCreateParams` has no effort property at its top level. The `Effort` enum offers four values: `Effort.Low`, `Effort.Medium`, `Effort.High` and `Effort.Max`. No wrapper has to be constructed around the chosen value, since `ApiEnum<string, Effort>` converts implicitly from the enum.

```csharp
OutputConfig = new OutputConfig { Effort = Effort.High },
```

Thinking is configured through the `Thinking` property. Pairing an effort level with adaptive thinking is how a C# developer gets control over the balance between cost and quality:

```csharp
Thinking = new ThinkingConfigAdaptive(),
OutputConfig = new OutputConfig { Effort = Effort.Medium },
```

Speed, unlike effort, sits directly on the request. Fast mode is switched on with `Speed = Speed.Fast`, and the call goes through the ordinary non-beta path, `client.Messages.Create`. This example uses `claude-opus-5-5`:

```csharp
var response = await client.Messages.Create(new MessageCreateParams {
    Model = "claude-opus-5-5", MaxTokens = 4096,
    Speed = Speed.Fast,
    Messages = [new UserMessageParam { Content = "Hello" }],
});
```

The placement rule to remember is that `Speed` and `Thinking` are assigned on `MessageCreateParams` itself, while `Effort` is always reached through `OutputConfig`.